High-frequency runs, latency-sensitive paths, and a founder's request for cheaper or faster operation are the examples that tip model choice toward a Sonnet-class model, because in those cases speed or run cost matters more. Absent such a reason, the newest Opus-class model is the default. A `GET` request to `/v1/models` on `api.anthropic.com` returns the available model ids to choose from. This guidance is what Anthropic's launch-your-agent skill gives Claude when it sets up an agent on Claude Managed Agents.